**Q: The machine has neither `node` nor `bun`, and I'd rather not add a runtime. Is the Claude API skill's eval workflow off the table?**

It still works, with no install. This situation is common in Python-only projects, and the answer is to write the eval runner in the project's own language in place of `runner-scaffold.mjs`. The replacement has to honor the same contract: rows in `results.jsonl`, per-case transcripts at `traces/<id>_rep<k>.json`, an `errors.jsonl` file, and variant directories named `baseline` or `v<N>`. Field definitions are in `shared/evals/report/SCHEMA.md`. It should also keep the scaffold's properties, including the harness-integrity gate that only the user approves. Without either runtime, the deliverable is a markdown table computed from `results.jsonl`, plus the trace file paths.